Anthropic.Mcp 1.0.0, released on 2026-10-21 as part of the Anthropic C# SDK, added support for a new API version named 2026-10-21. The package's changelog recorded this change twice with identical wording, "add support for new API version 2026-10-21": once under Features and once under BREAKING CHANGES. C# developers upgrading to 1.0.0 should therefore read the new API version support as both an addition and a breaking change.